Someone building a museum audio-guide backend on App Engine has fetched a signed token from Google and decoded it. He wants to know whether it looks right before presenting it to the Claude API.

For Workload Identity Federation (WIF), which exchanges a Google identity token for a short-lived Claude API access token, a token requested with `format=full` decodes to a payload like this:

```json
{
  "iss": "https://accounts.google.com",
  "aud": "https://api.anthropic.com",
  "sub": "104892...",
  "azp": "104892...",
  "email": "inference-worker@my-project.iam.gserviceaccount.com",
  "email_verified": true,
  "exp": 1775527120
}
```

The seven fields, called claims, are `iss`, `aud`, `sub`, `azp`, `email`, `email_verified` and `exp`. He can confirm that `iss` is Google's issuer URL and that `aud` is the audience he requested and registered with Anthropic. `sub` holds the service account's numeric unique ID, and `email` holds its readable address. Those last two values go into the federation rule that he creates with Anthropic.